**If a company gives no guidance, does the earnings-reviewer plugin just skip that part of the earnings update?**

It does not. Step 8 of the plugin's earnings-analysis skill, in Anthropic's financial-services repository, covers both cases. When a company provides no guidance (its own forecast), Claude is told to note this explicitly and to provide an independent outlook based on the results and commentary.

When guidance was given, Claude compares it with the prior guidance and with both internal estimates and Street estimates, meaning those of outside analysts. It then assesses credibility by asking whether the company has a track record of sandbagging (guiding deliberately low) or of beating, and it identifies the key assumptions behind the guidance.